A carousel in an MCP App for Claude can sweep to the very edges of the screen during a swipe and still stop with its items away from the device edges. The resting position comes from setting `scroll-padding-inline` on the scroll container to the pixel values `safeAreaInsets.left` and `safeAreaInsets.right`, which the host provides in `hostContext`. The bleed itself comes from borderless mode, where the host adds no padding, a good fit for any horizontally scrolling inline content.